A team moving from direct Messages API calls to Claude Managed Agents (beta) sessions keeps the same visibility into advice, provided the advisor model, consulted mid-turn for guidance, stays the same. Advice that arrived as plaintext before arrives as readable text content in the session, and advice that arrived redacted shows up as a redacted block. The move never exposes the advisor's thinking. Session delivery mirrors the result variants of the Messages advisor tool, `advisor_20260301`.